Two consultants compare notes. Elin's Claude for PowerPoint looks up current figures online while drafting slides. Marco's never does, so he keeps pasting text from his browser. Her firm connects through Vertex AI directly, and his uses Amazon Bedrock.

The difference is web search, which the Claude Office add-ins do not offer on Bedrock. It works with a Claude account. Among third-party platforms, it works where the provider allows it on:

- Vertex AI direct
- Foundry direct (Microsoft Foundry)
- LLM gateways that the add-in detects as routing to Vertex AI, Foundry or the Anthropic API

The add-in checks availability when it connects and again when the user changes models. Marco can ask his Claude admin which sign-in path fits his firm if the team needs web search.